**Q: If I don't tell Claude what time I want my posts to go out, what time does the canva-creator skill pick in HubSpot? And are there rules about the format?**

The default is noon local time in the business owner's timezone. The HubSpot staging reference in the canva-creator skill, part of Anthropic's small-business plugin, tells Claude to use that time unless the owner specifies otherwise. The send time goes in the `scheduledAt` field of the social post request. It is an ISO 8601 timestamp that includes a timezone offset, and it must be in the future relative to the moment the API call is made. The reference's sample request shows the format:

```
"scheduledAt": "2026-06-03T10:00:00Z"
```